A newsroom's publishing tool uses written house instructions for Claude, and they have become muddled. One line says "until March, use the old export." The same item is called a story, a piece and an article. The sole example is "format things nicely," and the publishing procedure is one long paragraph.

These instructions are an Agent Skill's `SKILL.md`, and four quality checks for Skills cover the problems:

- Time-sensitive information should be absent, or confined to an "old patterns" section.
- Terminology should be consistent throughout.
- Examples should be concrete rather than abstract.
- Workflows should have clear steps.

The developer moves the dated export note under an "old patterns" heading and settles on "article" everywhere. She swaps the vague example for a real headline shown before and after formatting, and rewrites the procedure as numbered steps.